A finance manager has to brief the board and wants to know exactly what she would receive from a ratio analysis run through Claude, including whether there is a file to circulate.

Results from the analyzing-financial-statements skill in Anthropic's claude-cookbooks repository have five parts. She gets the calculated ratios with their values, interpretation and insights, and an Excel report with formatted results. Two further parts are conditional. Industry benchmark comparisons appear when they are available, so she should not promise the board one in advance. Trend analysis appears if multiple periods are provided, which means a single year of statements will not produce it. To show how the business has moved over time, she supplies several periods of data.